**Getting SOX samples, workpapers and assessments from Claude**

Someone who needs a list of controls to test, sample selections for SOX testing, testing workpapers or control assessments can get them from a prebuilt skill in Claude Cowork. The structure for listing controls and building workpapers is already in place, so the user does not have to design it. The skill to run is `/sox-testing`, and it becomes available by adding the Finance plugin.